# Briefing: What the anthropics/claude-cookbooks Repository Offers

**What it is.** The GitHub repository anthropics/claude-cookbooks hosts the Claude Cookbooks, code and guides intended to help developers build with Claude. Its snippets are written to be copied and integrated into a developer's own projects.

**How it is indexed.** The README's table of recipes sorts the material under five headings: Capabilities, Tool Use and Integration, Third-Party Integrations, Multimodal Capabilities, and Advanced Techniques.

**A sample recipe.** The Sub-agents recipe is listed under Advanced Techniques and teaches how to use Haiku as a sub-agent in combination with Opus. Its notebook is `multimodal/using_sub_agents.ipynb`, so the file is stored in the `multimodal` folder even though the table files it under a different heading.

**How it grows.** Contributions from the developer community are welcome, and they range in size from fixing a typo or submitting an idea to improving an existing guide or adding a new one. Two requests apply to contributors. They should look through existing issues and pull requests beforehand to avoid duplicated effort, and they should share ideas for new examples or guides on the issues page.

**Where it points for AWS.** Beyond its own recipes, the README names two additional resources. The first, Anthropic on AWS (aws-samples/anthropic-on-aws), offers examples and solutions for using Claude on AWS infrastructure. The second, AWS Samples, is AWS's collection of code samples, which can be adapted for use with Claude. Some of those samples may need modification before they work optimally with Claude.